`thinking={"type": "disabled"}` and `thinking={"type": "between_tools"}` both turn thinking off, the first on models such as Claude Sonnet 5 and the second on Claude Sonnet 5.5. Sent to Claude Sonnet 5.6 through the Messages API, either setting returns a 400 `invalid_request_error`. For `disabled`, the message reads:

```text
"thinking.type.disabled" is not supported for this model. Use "thinking.type.adaptive" and to minimize thinking, set "output_config.effort" to "low".
```

The `between_tools` message differs only in the type that it names.